**Does OpenSEO for Claude work with Google Search Console? I think it does, but I'm not sure what else it covers.**

You're right. The OpenSEO plugin's listing in the Claude marketplace says it connects with popular integrations, and it names Google Search Console and Google Analytics as examples. As for the work it supports, the listing mentions four kinds of search engine optimization (SEO) tasks: keyword research, competitor research, backlinks and site audits. It adds "and much more," so those four are presented as examples, not as the whole set of what OpenSEO can do.